**Our legacy prompt opens Claude's reply with an agreeable phrase so it won't decline ordinary tasks. If we delete that during migration, what do we put in its place?**

Put the effort into a clear request in the `user` message. The agreeable opening is a prefill, a partial assistant message that Claude continues from, and developers once used it to steer around unnecessary refusals. Starting with Claude 4.6 models and Claude Mythos Preview, a prefill on the last assistant turn is unsupported and the Claude API returns a 400 error, so it has to go when you move to those models.

Losing it should cost you little. Claude is now much better at refusing appropriately, and on these models clear prompting in the `user` message, with no prefill, should be sufficient.